No display size and no beta header accompany the hosted computer declaration on the first-party Claude API. The coordinate frame comes from the screenshots sent, since positions are measured in screenshot pixels. The entry has no name field either, and that one entry declares a separate member tool for each computer action. Anthropic's computer-use-best-practices demo in anthropics/claude-quickstarts uses this form in hosted mode. It is the computer toolset, written `{"type": "computer_toolset_20260801"}`.